**Q: Can one slash command in Claude Code run on a different model from the rest of my chat? How would I choose?**

Yes. The `model` field in the command's YAML frontmatter, the configuration block at the top of its Markdown file, specifies the model that executes the command. It is a string with the value `sonnet`, `opus` or `haiku`. Without the field, the command inherits the model from the conversation.

```yaml
---
model: haiku
---
```

The command-development skill in Anthropic's plugin-dev plugin suggests a use case for each value. It pairs `haiku` with fast, simple commands, `sonnet` with standard workflows, and `opus` with complex analysis. The skill's own security review example sets `model: sonnet`.